**Adding an unlisted tool to payroll planning**

An owner's preferred tool may be missing from the list of tested connectors, and that does not rule it out. The route is `build-connector`, which searches the connector directory, turns to Zapier if the tool is not found there, and does not hand-build against a raw API. The approval gates that govern other optional connectors apply equally to the newly connected tool. Offering this route is what plan-payroll, the payroll-planning skill of Anthropic's Small Business plugin, asks of Claude in that situation.